`app-release-prep` is a skill in the AppScreens plugin from the Claude marketplace. It prepares an App Store or Google Play release around the build. The skill writes a release brief, writes the listing copy and plans which screenshot changes are needed. Previewing listing text and applying it are also described, on the condition that AppScreens is connected.